**I have an agent and an environment. How do I actually start a run?**

First time with Claude Managed Agents here. Both objects exist, and I'm using the Anthropic C# SDK. What ties them together?

**Answer:** A session does. Create one with `client.Beta.Sessions.Create`, pointing at the agent and the environment by their IDs:

```csharp
using Anthropic.Models.Beta.Sessions;

var session = await client.Beta.Sessions.Create(new()
{
    Agent = agent.ID,
    EnvironmentID = environment.ID,
    AsyncTools = new BetaManagedAgentsSessionAsyncToolsEnabledParams(),
});
```

Watch the property names: the agent's ID goes in `Agent`, and the environment's ID goes in `EnvironmentID`. Setting `AsyncTools` to a `BetaManagedAgentsSessionAsyncToolsEnabledParams` enables async tools for the session. Managed Agents is a beta feature, and this method sends the beta header without extra code. The returned `session.ID` is what you use to send and stream events.